**Q: My post-upgrade test is "no errors in the logs means success." Good enough for self-hosted Claude Managed Agents going from 0.16.0 to 0.20.0?**

Not quite, because several changes in releases after 0.16.0 raised no error at all. Test these three directly:

* **Memory store permissions:** The numbers for `access` swapped meanings, so a client that sends a number gets the opposite permission. Send `read_only` or `read_write`.
* **Quiet event streams:** A stream with no event for 10 minutes closes, and the turn might still be running. Clients should reconnect and list past events.
* **Fast mode:** Existing agents that miss the fast mode requirements run at standard speed. This affects fast mode on Claude Opus 4.8, or on any model through Amazon Bedrock, Microsoft Foundry, or a `bedrock-invoke` model gateway.